Rows that sum cost over the whole requested period, with both ends of that period rounded down to the hour, are what a Claude Enterprise organization receives when it asks for per-user cost without time buckets. A start of 14:20, for instance, is handled as 14:00, and the end boundary is rounded the same way. This is how the legacy `GET /v1/organizations/analytics/user_cost_report` behaves whenever the optional `bucket_width` parameter is omitted.